**Planning a sprint around Claude's async tools. What gaps in the sample Python loop should I put on the board?**

Five. Async tools on the Claude Messages API let you answer a slow tool call with a `tool_result` whose `status` is `"running"` and send the outcome later. The sample Python loop shows that cycle, but it was kept short on purpose. It lacks:

- progress updates while a call runs
- user messages after the first one
- recovery once the SDK's retries run out: the loop ends and its `finally` block stops the running work
- cases for server tools, the MCP connector and programmatic tool calling
- the `thinking` parameter and `fallbacks`

The programs in the tutorial "Build an async tool loop" omit the same things, so starting from another language doesn't shorten the list.